Claude Sonnet 5 and Claude Sonnet 5.5 use one tokenizer, which counts the same text as about 30% more tokens than Claude Sonnet 4.6 does. On Claude Platform both cost $2 input and $10 output per million tokens, with 1M context and 128K max output, but of the two only Sonnet 5.5 has cache reads at $0.10. Sonnet 5 delivers near-Opus quality on coding and agentic work, high-resolution vision (2576px), and effort levels `low`, `medium`, `high`, `xhigh` and `max`.